**Where a fallback credit token can be redeemed**

Fallback credit is a beta feature of the Claude API that lets a refused request be retried on another model without paying to cache the conversation twice. The refusal carries a credit token, and the retry sends it back. That token is tied to the place it came from, and three 400 `invalid_request_error` messages report a retry that arrives from somewhere else.

The narrowest check is the workspace. A retry sent from a workspace other than the one that received the refusal fails with:

```text
fallback_credit_token: does not belong to this workspace
```

The remedy is to send the retry from the workspace that got the refusal.

One level up is the organization. A retry from another organization returns:

```text
fallback_credit_token: does not belong to this organization
```

Here the retry needs the same credentials as the refused request. The wording changes on two platforms. Claude Models on Google Cloud (Google managed) and Amazon Bedrock have no workspaces and bind the token to the caller identity, and on them the message ends with `this account` in place of `this organization`. Reusing the refused request's credentials fixes that variant too.

The broadest check is the platform itself:

```text
fallback_credit_token: was issued on a different platform
```

A token obtained on one platform, such as the Claude API, can't be carried to another, such as Microsoft Foundry. The developer has two choices: retry on the platform that issued the token, or drop the token and send the retry without it.